**Prior Auth Review is a sample to customize**

The Prior Auth Review skill for Claude is a sample skill. It gives users a starting point that they customize for their own use cases in reviewing prior authorization request packets. Users should review the skill's README.md file before using it. That advice holds whether the skill is uploaded in Claude.ai or installed in Claude Code.